**All I'm doing is regranting access to an account we linked ages ago, and clicking Next throws "Account limit reached". I'm not adding anything!**

Contact Anthropic support and tell them that the account is already linked. That's the remedy when the message appears on clicking **Next** as you regrant access to a linked account in Anthropic's Verification Portal. The account stays linked in the meantime.

In general, "Account limit reached" applies to the cloud that you selected: your organization already has the most accounts that it can link on that cloud. If you were adding a new AWS account, Google Cloud project, or Azure subscription, you'd contact your account team or Anthropic support to link more.